**How to write one configuration file for Claude Opus 4.6 on six platforms**

Claude Opus 4.6 is offered on six platforms, and a single lookup table keeps their model IDs out of application code. The example uses plain Python with key names of our own choosing.

**1. Map each platform to its model ID.**

```python
MODEL_IDS = {
    "claude_api": "claude-opus-4-6",
    "microsoft_foundry": "claude-opus-4-6",
    "claude_platform_on_aws": "claude-opus-4-6",
    "google_cloud_google_managed": "claude-opus-4-6",
    "google_cloud_anthropic_managed": "claude-opus-4-6",
    "bedrock_runtime": "global.anthropic.claude-opus-4-6-v1",
}
```

Five entries share a value. The two Google Cloud rows stand for Claude Models on Google Cloud, which comes in Google managed and Anthropic managed variants.

**2. Treat the two AWS routes as different targets.** Claude Platform on AWS takes the short ID. Amazon Bedrock is the single exception: it uses a Bedrock-style ID, and the model is reached on the `bedrock-runtime` endpoint through the InvokeModel and Converse APIs.

**3. Record the model's limits next to the IDs.** Claude Opus 4.6 has a context window of 1M tokens. On the synchronous Messages API it can output at most 128K tokens. Input may be text or images, and output is text, so reject other media types before sending a request.

**4. Write down the effort level you intend.** The effort parameter steers how much the model thinks. On the Claude API it defaults to `high` for Claude Opus 4.6, as it does for Claude Fable 5.2, whereas Claude Opus 5.6, Claude Sonnet 5.6, and Claude Haiku 5.5 default to `medium`. An explicit value keeps the setting stable if the model changes later.